**One wizard for cloud resources, consent and manifest**

Provisioning cloud resources, handling admin consent and writing the add-in's manifest are all parts of setting up the Claude Office add-in to use an organization's own cloud. In Anthropic's `claude-for-msft-365-install` plugin, from the `anthropics/financial-services` repository, a single command covers these three tasks interactively. That wizard is started in the session with `/claude-for-msft-365-install:setup`.